Retry code that catches a 400, deletes the `thinking` blocks from the outgoing request and resends it can appear to work. The stored conversation still holds the blocks that the Claude API's preserved-thinking check refused, though, so the following turn sends them again and meets the same error. The cycle repeats on every turn until the conversation ends. Breaking it takes a removal that always yields the same result and is saved with the conversation's state. A removal missing those qualities is the failure mode called an unrecorded strip.